**Q: When Claude refuses a request, can the SDK automatically try a different model for me? We run partly on Bedrock and partly on Foundry, if that matters.**

Yes. Claude Platform calls this client-side fallback. It is a middleware in the SDK that takes a refused request and retries it on fallback models that you list yourself.

Both of your platforms are covered, with the caveat that the feature is in beta everywhere it is offered. The beta is available on the Claude API, Amazon Bedrock (bedrock-runtime included), Claude Platform on AWS, Microsoft Foundry, and Claude Models on Google Cloud in both its Anthropic managed and Google managed forms.